**Q: I thought a latency report had to start with a fresh baseline benchmark. We have no timing logs for our Claude API app, so what goes under "today's speed"?**

Write "not measured yet". In a latency optimization report, the "today's speed" section is filled from logs where they exist, and otherwise it carries that plain statement.

The current speed does get measured: each timed run measures it beside the change being tested. That arrangement follows from how comparisons on the Claude API are made. Latency varies with traffic load and time of day, so a change is timed against the current setup within the same run and never against a number captured earlier.